Constraint compliance, in the variant manifest contract of the claude-for-manufacturing plugin, is the check of whether a design option meets the hard requirements of a trade study. The `trade-study-report` skill performs this check separately from scoring. An option that violates a hard requirement is "disqualified, not low-scoring", in the contract's words, and the contract describes mixing the two as a common error.